**A colleague told me to "use the inference profile ID" for Claude on Bedrock. Is that a separate identifier, unrelated to the model name?**

It is built from the model's ID. An inference profile ID is the Amazon Bedrock base model ID with a prefix added at the start, such as `us.` or `global.`:

```text
global.anthropic.claude-opus-5-5
```

Here `global.` is the prefix and `anthropic.claude-opus-5-5` is the base model ID.

This prefixed form is what you pass on the `bedrock-runtime` endpoint. It applies to dateless models from the Claude 4.6 generation onward and also to earlier dated ones like `anthropic.claude-haiku-4-5-20251001-v1:0`. Prefixes are listed per model, so check the ones for the model you're calling before choosing.